Controlling Chromium over the Chrome DevTools Protocol (CDP) is one way to implement a driver, the piece that carries out Claude's browser actions in the Anthropic SDK's beta browser toolset. Sample code that takes this approach exists in Python and in TypeScript, with the warning that it isn't production code. It lives in the claude-quickstarts repository, at https://github.com/anthropics/claude-quickstarts/tree/main/browser-toolset.